**`handleWebhook` in the Zoom Team Chat chatbot example**

`handleWebhook` is the entry function in `routes/webhook.js`, part of the Team Chat chatbot setup example in the Zoom plugin (`partner-built/zoom-plugin` in the GitHub repository anthropics/knowledge-work-plugins). It works in three steps. It calls `verifyZoomWebhookSignature(req)`, imported from `../utils/validation`, then destructures `event` and `payload` from the request body, then dispatches on the event name with a `switch` statement.

```javascript
async function handleWebhook(req, res) {
  try {
    // Verify signature
    verifyZoomWebhookSignature(req);

    const { event, payload } = req.body;

    switch (event) {
      case 'endpoint.url_validation':
        return handleUrlValidation(req, res);
      // remaining cases
    }
  } catch (error) {
    // error responses
  }
}
```